**Runbook: the first ten minutes with Claude tool use in Python**

Anthropic's "Build a tool-using agent" tutorial builds a calendar agent in five stages that it calls rings. Every ring is a complete program that adds exactly one concept, and any of them can be pasted into an empty file and run without the others. The sequence opens with one tool in a single turn, has you write the agentic loop by hand, and finally swaps that loop for the SDK's tool runner abstraction. This runbook gets Ring 1's first request sent.

1. **Set the key.** Put your API key in the `ANTHROPIC_API_KEY` environment variable, where the client looks for it.
2. **Import two modules.** `anthropic` supplies the client, and `json` is needed later to serialize the tool's result for the `content` of a `tool_result` block.
3. **Describe a tool.** Each item in `tools` has a `name`, a `description` and an `input_schema`. The schema here is trimmed to the required fields.
4. **Send the request.** Claude determines whether to call the tool based on the message and the description.

```python
import json

import anthropic

client = anthropic.Anthropic()

tools = [
    {
        "name": "create_calendar_event",
        "description": "Create a calendar event with attendees and optional recurrence.",
        "input_schema": {
            "type": "object",
            "properties": {
                "title": {"type": "string"},
                "start": {"type": "string", "format": "date-time"},
                "end": {"type": "string", "format": "date-time"},
            },
            "required": ["title", "start", "end"],
        },
    }
]

response = client.messages.create(
    model="claude-opus-5-6",
    max_tokens=1024,
    tools=tools,
    tool_choice={"type": "auto", "disable_parallel_tool_use": True},
    messages=[{"role": "user", "content": "Book a 30-minute review on March 30, 2026 at 2pm."}],
)
print(response.stop_reason)
```

5. **Reuse the settings.** Ring 1's follow-up request, which returns the result, passes the same `model`, `max_tokens`, `tools` and `tool_choice` values again.